Subscribers on the Pro, Max, and Ultra plans gained a research preview on November 30, 2026 that lets a Claude Code session running in the cloud execute commands on their own machine. Anthropic published the news in its Claude changelog, tagged the entry Beta, and titled it "Local tools are now available in Claude Code cloud sessions".